# Workspace trust and project MCP server approvals in Claude Code

A project can share Model Context Protocol (MCP) servers by committing a `.mcp.json` file at its root. Claude Code requires approval before it connects to these project-scoped servers, and whether an approval counts depends on where it is stored and whether the folder is trusted. A folder becomes trusted when you run `claude` in it and accept the workspace trust dialog.

Until then, `claude mcp list` and `claude mcp get` read approvals only from settings files that aren't checked into the repository, so a cloned repository cannot approve its own servers. If `enableAllProjectMcpServers` or `enabledMcpjsonServers` is committed to the project's `.claude/settings.json`, it is ignored in an untrusted folder. The server remains at `⏸ Pending approval` and is neither connected nor health-checked.

Three sources of approval keep working in an untrusted folder:

- your user settings at `~/.claude/settings.json`
- managed settings
- settings passed with `--settings`

Rejections are not limited by trust. A `disabledMcpjsonServers` entry in any settings file still rejects the server.

The file `.claude/settings.local.json` is a middle case. Claude Code applies its approvals when the file is untracked, and it runs git to find out whether that is so. Because the git check runs only in a trusted folder, a folder you have never trusted waits for the trust dialog before the file's approvals take effect. The exception is your own configuration home, meaning your home directory or a directory whose `.claude` you have set as `CLAUDE_CONFIG_DIR`.

Older releases handled that file differently. Before v2.1.207, Claude Code applied approvals from an untracked `.claude/settings.local.json` even in a folder that had never been trusted.